Two paralegals each message Claude privately in Slack, one to one, and their office manager wonders who pays. The answer in Claude Tag turns on whether the sender has connected a Claude account.

The first paralegal has connected one. Her one-to-one DMs bill to her own seat and are capped by that seat's usual limits. The organization's spend limit, the monthly cap on Claude Tag's use of the usage balance, does not cap them.

The second paralegal hasn't connected a Claude account. His one-to-one DMs bill to the organization's usage balance and are capped by the limits for each member. When the office manager sorts out a DM's cost, the first thing to check is whether the sender's Claude account is connected.